The math-olympiad skill in Anthropic's anthropics/claude-plugins-official repository varies starting angles across its solver agents and points to `references/solver_heuristics.md` for them. The eight angles are to work out small cases (testing past n=3), look for an invariant or monovariant, consider the extremal case, try induction, look for symmetries, work backwards, drop a condition to see where the claim becomes trivially false, and generalize. For the last one the skill invokes the inventor's paradox: more structure is sometimes easier.